A customer-support assistant holds very long conversations and periodically compacts them. The developer's logs show several stopped Claude responses that came back with no way to continue, and she wants to sort out why.

Resumable Messages, a Claude Messages API beta (header `resumption-2026-10-08`), doesn't issue a resumption token, the value that continues a stopped turn, for every stop. Two cases are certain. A compaction request never gets a token. A response also gets none when its resuming request wouldn't fit in the request size limit or the context window.

Other cases are less definite. A short response might not get a token, and other conditions can prevent one too. Her compaction calls and nearly full conversations fit the certain cases, but that list isn't exhaustive. The assistant should check every response for a token instead of predicting one.